**Pushes stay in the current repository**

A request for Claude to push changes into a second repository will not succeed, because the GitHub app token it holds is sandboxed to the repository where it is running. Public repositories remain readable, on the condition that the workflow author supplies Claude with tools for reading them. For these reasons, the FAQ of Claude Code Action (`anthropics/claude-code-action`) answers no when asked whether Claude can work across multiple repositories.